**Q: Can the session history alone tell me whether my custom tool already ran? I'd rather not keep my own records. (C# client, Managed Agents.)**

It can't. A custom tool is one that your client runs, and in the history of a Claude Managed Agents (beta) session, a call that you ran but whose result failed to send looks like it's waiting too. Reconnect logic that trusts the history alone risks starting it twice.

Your tool-running function needs two writes:

1. Store the call's `ID` (from `BetaManagedAgentsAgentCustomToolUseEvent`) before starting the tool.
2. Store the output before sending the `BetaManagedAgentsUserCustomToolResultEventParams` event.

Both go in storage that outlives the client. Put this in place before you add reconnects. For a call whose ID is stored, resend the output, or send an error result saying that the outcome is unknown.